**I supervise a housing clinic. My understanding is that when Anthropic's legal-clinic client-intake skill notices a possible conflict of interest, it passes the issue to me and doesn't try to clear it. Have I got that right?**

Yes. Resolving conflicts is on the list of things the client-intake skill in the claude-for-legal legal-clinic plugin does not do; it flags them for the supervising professor. During an intake run with `/legal-clinic:client-intake`, Claude is told to check, at minimum, whether the clinic represents or has represented the opposing party, whether any related parties create a conflict, and whether there is a positional conflict, meaning the case asks for something that would hurt another clinic client. The instruction for whatever it finds is "Don't resolve the conflict — surface it." The flag appears in the summary's conflict check, and working it out is left to you.